The Org reports CSV download in Claude Academy has one row per learner per course. Its columns are:

```
claude_account_id, learner_email, course_slug, course_title, state, enrolled_at, completed_at, badge_issued_at
```

The `state` column holds Enrolled, In progress, Completed, Badge earned, or Withdrawn. Times are in UTC. On some rows `learner_email` is empty, and `claude_account_id` still identifies the learner in those cases.